**A failed report refresh does not block the brief**

When `python3` is not available, or the report refresh fails, the code-modernization plugin's `modernize-brief` command does not want the work to halt. Its instruction to Claude is to mention the problem in a single line and continue, because refreshing the report is only a convenience. The refresh comes once the Modernization Brief has been written, and it runs the plugin's `build_report.py` script on the system being modernized, passed as `$system`:

```
python3 "${CLAUDE_PLUGIN_ROOT}/scripts/build_report.py" $system
```